**Putting the runners' address into the Agent Proxy certificate**

Self-hosted runners connect to Claude Code's self-hosted Agent Proxy (public beta) at one address, and the listener certificate has to carry it. That address goes into the `PROXY_SAN` variable of the proxy's CA script, in the form `DNS:<host>` for a host name or `IP:<address>` for an IP address. Once saved to a file and run with `bash` as root, the script issues both certificate authorities and the listener certificate for 1825 days, or five years, and prints `OK` last on success.

```bash
PROXY_SAN='DNS:<proxy-host>'
printf '%s\n' "subjectAltName=$PROXY_SAN" 'extendedKeyUsage=serverAuth' \
  'authorityKeyIdentifier=keyid' > tls-ext
openssl x509 -req -in tls-request -CA serving-ca.crt -CAkey serving-ca-key \
  -set_serial "0x$(openssl rand -hex 16)" -days 1825 -extfile tls-ext -out tls.crt
```